**Which admin accepts the terms for end-customer ZDR?**

The organization that creates your user profiles is the one whose admin accepts the terms for offering zero data retention (ZDR) to your customers. A company using Amazon Bedrock begins that task in AWS. Otherwise, for a Claude API organization, the admin goes to https://portal.anthropic.com/programs/platform-terms, signs in and picks the organization. The Platform Zero Data Retention terms are accepted there, under **Programs** in the Verification Portal.